**Q: Which compliance activity fires when an API spend cap is first set on a workspace, and what fields should my parser expect?**

The type is `workspace_spend_limit_created`. The Compliance API returns it from `GET /v1/compliance/activities` when a workspace-level API spend limit is created.

Its specific fields are all optional and nullable:

- `limit_action` (string)
- `limit_usd` (number)
- `request_source` (`"admin_api"`, `"console"` or `"unspecified"`)
- `tagged_spend_limit_id` (string)
- `workspace_id` (string)

Alongside those it has an `actor` and the optional `id`, `created_at`, `organization_id` and `organization_uuid`. The creation of a Claude Code spend limit, per-member or workspace-default, is logged under a different type, `workspace_member_spend_limit_created`.